Matching a warning or error from Claude for M365 to its trace on your OpenTelemetry collector means bridging slightly different attribute names. The value that spans hold in `session.id` appears on the add-in's diagnostic log records as `session_id`. Likewise, `agent.surface` and `agent.vendor` on spans correspond to `surface` and `vendor`. To learn which Office platform was involved and, for Claude for Outlook, which Outlook client, read `office.platform` and `office.host_detail`, which are present only if the add-in recorded those values.